**How to permanently delete a removed user's account in a Claude Team or Enterprise organization**

Taking someone off a Claude Team or Enterprise organization ends their membership, but their account and data continue to exist. To erase them, an Owner or the Primary Owner has to ask Anthropic Support. Deletion is permanent and can't be undone, so work through these steps in order.

1. **Export first if you want a copy.** Run an organization data export from the Primary Owner's account before requesting anything. A removed user's data is still part of that export. Data exports don't include the new version of projects (beta) yet.

2. **Look at the artifacts while the account exists.** The export lists the user's artifacts as links rather than copies. You may be unable to open the private ones, and every one of these links stops working once the account is deleted.

3. **Handle SCIM if your organization uses it.** Where users are provisioned through SCIM, remove the person in your identity provider (IdP). If they remain there, they may be provisioned again.

4. **Write to Support from your own email address.** The message needs the email address of the user concerned and a written confirmation that both the account and its data should be deleted.

A request from an Owner might read: "Please permanently delete the account and data of jordan@example.com, who has been removed from our organization. I confirm that this account and its data should be deleted."